**I'm new to Claude Platform on AWS. My small app sends messages, counts tokens beforehand, and looks up which models exist. Which IAM permissions does it need?**

Four actions cover those calls, each written in a policy with the `aws-external-anthropic:` prefix:

| What the app does | Route | IAM action |
| --- | --- | --- |
| Sends a message | `POST /v1/messages` | `CreateInference` |
| Counts tokens | `POST /v1/messages/count_tokens` | `CountTokens` |
| Lists models | `GET /v1/models` | `ListModels` |
| Looks up one model | `GET /v1/models/{id}` | `GetModel` |

Token counting has an action of its own even though its route sits under `/v1/messages`, so grant `CountTokens` alongside `CreateInference`. The two model routes are likewise split: `ListModels` handles the collection, and `GetModel` handles a single model by ID.